**Alerting when self-hosted Managed Agents workers go silent**

*How can I tell from the outside whether my self-hosted workers are still alive? I'd rather not build a separate health check.*

The queue statistics already carry a liveness signal. Call `GET /v1/environments/{environment_id}/work/stats` on your self-hosted Claude Managed Agents environment (beta) and read `workers_polling`. It reports how many workers have polled within the last 30 seconds, and liveness alerting is what it's meant for.

Field names differ by SDK: Java and PHP use `workersPolling`, while C# and Go use `WorkersPolling`. Run the check from monitoring tooling outside the worker host, authenticated with your organization API key.